**To undo a Claude Tag Bundle attachment later, surely the channel ID is enough? My script throws away the attach response.**

Keep it, because detaching takes the Bundle target's ID plus the Bundle's ID. A Bundle target is one attachment of a Bundle (a named set of access for Claude) to a Slack channel or workspace, and the attach request returns it. For a channel, the response is:

```json
{
  "type": "slack_channel",
  "id": "btgt_011CZkZpBv9yQd6wKhAr8MnU1CZkZwPd5fSj8tMxUr3ZcH",
  "slack_channel_id": "slch_011CZkZmRt4vNq8sHbYw2KdX",
  "created_at": "2026-10-19T16:21:44Z"
}
```

Save `id`, the `btgt_` value, next to the Bundle's `capp_` ID. In the Python SDK it's `target.id` on the object that `client.beta.organization.claude_tag.bundles.targets.create()` returns. The Claude Tag API is a beta for Claude Enterprise organizations only.